Comic artists send page scans and PDF scripts to a continuity-checking agent, dozens at a time. The studio's developer wonders how much of that can travel to the model at once, and what happens to the overflow.

On a self-hosted Claude Managed Agents server, the messages of one model call can hold at most 64 MiB by default:

```yaml
limits:
  max_model_request_bytes: 67108864
```

The environment variable is `CMA_LIMITS__MAX_MODEL_REQUEST_BYTES`. When messages exceed the limit, the server drops images and PDFs and then summarizes. If they still don't fit, the session ends permanently.

A higher number is not a general remedy for image-heavy work. The limit should be raised only for a model gateway that accepts larger calls, so the developer leaves it alone unless the studio's gateway does. Any non-default value should be at least 1 MiB.